**What the OneSignal plugin does with a project**

The OneSignal plugin for Claude Code starts working once Claude is pointed at a project. It first detects which platform the project uses. It then installs and initializes the OneSignal SDK and sets up the push credentials. As the last step, it proves that the integration works by sending a real test notification to the developer's device.